The `cold-start-interview` skill of the legal-builder-hub plugin (anthropics/claude-for-legal) ends its list of plugin abilities with a suggested first task. The user browses the registry, picks one skill that matches a current project, installs it and sees how the allowlist gate feels. The allowlist gate is the check a community skill goes through before it runs. As an alternative, the user can tell Claude what is on their plate and let Claude pick.